Late on a Friday, Tomás, an on-call engineer at a game studio, decides that one job queued in his team's Claude API environment should not keep going. He wants to end that single job and leave the environment itself alone.

The beta Environments API treats such a job as a work item, addressed by its `work_id` inside an environment, and provides the Stop Work endpoint for ending one:

```
POST /v1/environments/{environment_id}/work/{work_id}/stop
```

Tomás fills in the ID of the environment and the ID of the work item, then sends the request with the POST method. Stop Work initiates a shutdown of that work item, and the shutdown can be graceful or forced. The path names one specific work item, so he has no need for the Delete Environment or Archive Environment endpoints, which act on the whole environment.